**A functional skill in 15-30 minutes**

Often 15-30 minutes, within one sitting, is the time Anthropic's Complete Guide to Building Skills for Claude gives for building and testing a functional skill. The figure applies to a person who already has an MCP (Model Context Protocol) server and who can name the top 2-3 workflows they care about. The tool that the guide pairs with this estimate is skill-creator, a skill that assists with building and iterating on skills.